Before any call to the Claude Admin API's beta IP allowlist endpoints, a developer needs a credential for the organization whose list is being managed. Someone who uses the Claude Console without an organization therefore has a preliminary step. Setting up an organization comes first for anyone with an individual Claude Console account, and obtaining Admin API credentials follows.